**One of my Claude Code subagents died with `Agent terminated early due to an API error` plus a refusal message. Shouldn't it have asked me about switching models?**

It won't ask. A subagent that Claude starts with the Agent tool, whether built-in or custom, never pauses when a safety classifier flags its request. If a fallback model is available, the outcome follows your **Switch models when a message is flagged** choice in `/config`:

* **Switch automatically**, or no choice made yet: the request can re-run on the fallback model, and your session's model doesn't change.
* **Ask each time**: the subagent can fail with `Agent terminated early due to an API error` and the refusal message.

If no fallback model is available, the subagent can fail with that same error whichever option you picked.